A mobile developer once lost an afternoon to a bot that claimed a variable was undefined when it was not. He asks whether anything double-checks such claims in Anthropic's code-review plugin (anthropics/claude-plugins-official).

Step 5 of the `/code-review` command does. For each issue found by bug agents 3 and 4, it launches parallel subagents to validate the finding. Each receives the PR title, the PR description and a description of the issue, and must confirm with high confidence that the issue is real. If "variable is not defined" was flagged, the subagent checks that this is actually true in the code. For an issue involving a CLAUDE.md guideline file, it checks that the rule is scoped to the file and is actually violated.

Opus subagents handle bugs and logic issues, and sonnet agents handle CLAUDE.md violations. Step 6 then filters out any issue that was not validated.